A broad rule like `Bash(*)` in `permissions.allow` is ignored by Claude Code's auto mode, the mode that routes tool calls through a classifier, and some other allow rules approve destructive commands automatically. Claude Code can take both kinds out of `~/.claude/settings.json` for you. It proposes the removal as an offer, which comes up after it has saved a draft you accepted from `/auto-mode-setup`.